Resource resolution in Claude Managed Agents (beta) happens during session creation. Resources are the files, GitHub repositories and memory stores attached to a session. In the TypeScript call below, a bad `file.id` surfaces on `client.beta.sessions.create` itself, and the same holds for a GitHub repository that cannot be reached. Neither problem waits until the agent is partway through its run.

```ts
const session = await client.beta.sessions.create({
  agent: agent.id,
  environment_id: envId,
  resources: [
    { type: "file", file_id: file.id, mount_path: "/data.csv" }
  ],
});
```